**Q: Is there one common `getParams()` across the Claude SDK tool runners? I tried it in Java and it doesn't exist.**

`getParams()` is the PHP name, and each SDK's tool runner (a beta helper that runs Claude's tool loop) exposes its request parameters in its own way. Go uses a public field, Java uses a `params()` method, PHP uses `getParams()`, and Ruby lets you update the parameters in place.

```go
runner.Params.MaxTokens = 2048 // Go
```

```java
long current = runner.params().maxTokens(); // Java
```

```php
$current = $runner->getParams()['maxTokens']; // PHP
```

```ruby
runner.params.update(max_tokens: 2048) # Ruby
```

In Java and PHP, those calls only read. Writing goes through `setNextParams()` in Java and `setMessagesParams()` in PHP, and calling either one inside the loop skips the automatic append for that turn.